The risk from a compromised Claude API key can be reduced ahead of time by not letting any key stay in service indefinitely. A team picks a steady cadence, such as every 90 days, and at each interval creates fresh keys and deactivates the ones they replace. This practice is called rotating API keys, and it is among the best practices for securing Claude API access.